**Claude can see my Teams meetings but hits a permission error on transcripts. Using the local Microsoft 365 connector in Claude Desktop. What's missing?**

The missing scope is `OnlineMeetingTranscript.Read.All`. The standard read set includes `OnlineMeetings.Read`, which reads your online meetings, but transcripts need this separate optional scope. It requires tenant-admin consent, and transcript requests return a permission error until it's granted.

Ask your administrator to grant admin consent in Microsoft Entra first and then list the scope in the `scope` field of the connector's `managedMcpServers` entry. Listing it before consent makes Microsoft Entra refuse the whole token request with `AADSTS65001`. The administrator should also list the standard scopes to keep, because the connector requests exactly what `scope` lists plus `User.Read` and `offline_access`.